Sign language interpretation and language interpretation channels have different controllers in the Zoom Meeting SDK. Sign language uses `GetMeetingSignInterpretationController()` to reach `IMeetingSignInterpretationController`, and language channels use `GetMeetingInterpretationController()` to reach `IMeetingInterpretationController`. Live transcription is grouped with closed captions behind `GetMeetingClosedCaptionController()`, which returns `IClosedCaptionController`. Each of these is Windows-only, as recorded in the singleton hierarchy guide of the Zoom plugin in anthropics/knowledge-work-plugins.